Who on the team has access? The founder of a wedding-planning assistant wants that answer from the terminal, and asks a junior developer, signed in the ordinary way, to look it up.

The `ant` CLI has organization commands for the Admin API, the Claude Platform API for managing an organization. This one lists the members:

```bash
ant organization:users list
```

Two conditions apply. Managing an organization this way requires the latest version of `ant`. It also takes a sign-in with the `org:admin` scope, and signing in with that scope requires the admin role. If the junior developer lacks that role, an admin has to do the sign-in.

The reach differs as well. A usual sign-in works in one workspace, while an admin sign-in can make changes across the organization.